**I'd like somewhere in the cloud to run code and see a dev server through a live link. Someone told me the SDK skill in the Blaxel plugin is the one for that. Is that correct?**

Yes. In the Blaxel plugin on the Claude plugin marketplace, the `blaxel-sdk` skill is the one meant for creating cloud sandboxes. These sandboxes are microVMs, meaning small virtual machines, and the skill's description names three purposes for them: running code, starting dev servers and generating live preview URLs. A dev server with a live link matches the last two of those purposes directly.